makebox-ghl-agency is the agency-oriented skill in MakeBox for GoHighLevel, a plugin in the Claude marketplace that connects the GoHighLevel CRM to Claude through MakeBox MCP. It does two things. First, it inspects agency-level resources that are authorized. Second, it switches among GoHighLevel locations, limited to the locations that are permitted.